**The Semrush Plugin for Claude: Scope, Data and Audience**

Semrush is one of the plugins in the Claude marketplace, where it is listed at claude.com/marketplace/plugins/semrush with an "Add to Claude" link. Its subject is search and market research, and its listing names seven areas of coverage: SEO, keyword research, competitor analysis, traffic and market analytics, backlink analysis, domain analysis and PPC.

Some of these terms need a short explanation. SEO stands for search engine optimization, the work of improving how a site appears in unpaid search results. PPC stands for pay-per-click, a form of advertising in which the advertiser pays when someone clicks an ad. A keyword is a word or phrase that people type into a search engine, and a backlink is a link from another website to the site being studied.

The size of the underlying data is stated in four figures. According to the listing, the Semrush plugin gives access to 28.6 billion keywords, 808 million domain profiles, 142 geo databases and 43 trillion backlinks, written there as 28.6B, 808M, 142 and 43T. The listing describes this collection as "the data behind every SEO, competitor, and market decision worth making," which is its own characterization.

Four groups make up the intended audience. The plugin is described as built for SEO analysts, content strategists, marketers and growth teams.